To save typing, Luis set `metadata.pluginRoot` in his `marketplace.json` and listed a plugin by its bare name. When his company, on the Claude Enterprise plan, synced the repository to claude.ai, the plugin was rejected as an unsupported source.

Organization sync, which distributes plugins from a marketplace repository through **Organization settings**, limits how a plugin's location can be written. On Team and Enterprise plans, each plugin source must be of type `github`, `url`, or `git-subdir`, or else a relative path starting with `./`. A bare name under `metadata.pluginRoot` is none of these.

Luis fixes it by writing the path out in full:

```json
{
  "name": "deploy-tools",
  "source": "./plugins/deploy-tools"
}
```